**The file I fed Claude through a hand-written tool call just changed. Overwrite the old result with the new text?**

Don't overwrite it. When your application has written a `tool_use` block and its matching `tool_result` to deliver a file, both messages stay in the conversation as sent. On Claude models with preserved thinking, such as Claude Haiku 5.5, editing an earlier message can make the thinking after it invalid.

Deliver the new version as another pair, appended after the next user message, with a new `id`:

```json
{
  "role": "assistant",
  "content": [
    {
      "type": "tool_use",
      "id": "toolu_app_agents_md_2",
      "name": "read_file",
      "input": { "path": "AGENTS.md" }
    }
  ]
}
```

Follow it directly with a `user` message whose `tool_result` has `"tool_use_id": "toolu_app_agents_md_2"` and the updated text. Repeat this for each later version.